**Q: I assumed a plain kind cluster already enforces NetworkPolicy. Isn't the Calico install in the Claude Agent SDK Kubernetes hosting cookbook redundant?**

It isn't redundant. The default CNI (container networking plugin) in kind is kindnet, which doesn't enforce NetworkPolicy, so `kind-quickstart.sh` installs Calico to make the agent pods' egress lockdown take effect locally. According to the cookbook in anthropics/claude-cookbooks, enforcement is on by default on GKE, EKS, AKS or any Calico/Cilium cluster, and its egress-lockdown check works there unchanged. The cookbook's deployment notes add that the lockdown depends on an enforcing CNI, naming Cilium, Calico, GKE Dataplane V2 and EKS with the VPC CNI policy add-on.